To use information fetched from a Model Context Protocol (MCP) server, a client needs the content itself and some indication of how to interpret it. A MIME type such as `application/json` supplies that indication by telling the client how to parse what it received. The content, whether text or data, arrives together with this MIME type and with other metadata describing the resource. All three come back in the server's response to a resource read.